# Questions about signing in to and approving MCP servers in Claude Code

MCP (Model Context Protocol) servers add tools to Claude Code. Some need a sign-in, a token or your approval before they work.

**How do I see whether a server is connected?**
Use `/mcp` when you are inside a session, or `claude mcp list` from the shell. The `/mcp` panel does more than report status: you can reconnect or authenticate there and stay in the session.

**I added an OAuth server named `sentry`. How do I sign in?**
Start a session and run `/mcp`. Select `sentry`, press Enter and choose `Authenticate`. Sentry's sign-in page opens in your browser, and once you approve the connection there, Claude Code shows the server as connected.

**How can I tell that Claude is really using it?**
Ask something that depends on the service, such as `What Sentry projects do I have access to?`. The output should contain tool calls labeled with the server name `sentry`.

**My server uses a static token and not OAuth. Where does the token go?**
Pass it when you add the server. `claude mcp add` accepts it as `--header "Authorization: Bearer <token>"`.

**I dismissed the prompt to approve the servers in my project's `.mcp.json`. Can I get it back?**
Yes. `.mcp.json` is the project-scope configuration file in the project root, and its approval prompt returns after you run the following command and restart Claude Code:

```bash
claude mcp reset-project-choices
```